Ade runs operations for a chain of cafés and wrote a Python loop that sends each supplier report to Claude, waits for the answer, and only then starts on the next. The reports do not depend on each other, so the waiting seems pointless.

The Claude Cookbook recipe "Using Haiku as a sub-agent" (March 13, 2024) runs its Claude Haiku 5.5 calls concurrently with Python's `ThreadPoolExecutor`. Its `extract_info(pdf_path, haiku_prompt)` function sends one PDF's page images and a prompt to the Claude API. A small wrapper fixes the prompt so that only the path varies:

```python
from concurrent.futures import ThreadPoolExecutor

def process_pdf(pdf_path):
    return extract_info(pdf_path, haiku_prompt)

with ThreadPoolExecutor() as executor:
    extracted_info_list = list(executor.map(process_pdf, pdf_paths))
```

`executor.map` applies `process_pdf` to every entry in `pdf_paths`, and `list` gathers the results. Because the wrapper always passes the same `haiku_prompt`, each of Ade's reports receives identical instructions.